A systems administrator lets Claude Code run sandboxed commands without approving each one. Reviewing cleanup scripts, she asks what happens if a delete command ends up aimed at her home folder or the root of the filesystem.

The behavior she relies on is sandbox auto-allow, and the protection she is asking about is the dangerous-path safety check. Claude Code 2.1.116 included a security fix for how the two interact: sandbox auto-allow no longer bypasses the dangerous-path safety check for `rm` or `rmdir` when the target is `/`, `$HOME` or another critical system directory.

Before the fix, auto-allow bypassed the check for those commands. She should confirm that her machines run 2.1.116 or later, where such removals go through the safety check even with auto-allow in effect.